**Q: How does the discounted cash flow work get from the spreadsheet into the initiating-coverage report?**

Two DCF (discounted cash flow) tables are extracted from `[Company]_Financial_Model_[Date].xlsx` in Task 5 (Report Assembly) of the initiating-coverage skill, in Anthropic's anthropics/financial-services repository. The DCF Assumptions table comes from the `DCF` tab: Claude is told to take the first 20 rows of columns A-C, which hold Assumption, Value and Source. The DCF Sensitivity Matrix comes in full from the `Sensitivity Analysis` tab, with WACC (weighted average cost of capital) values as row headers and terminal growth rates as column headers. Both tabs belong to Task 3, the valuation analysis.